**Artifact creation split by MIME type**

An organization that wants to know which kinds of artifacts were created on a particular day can get a breakdown by MIME type from the beta organization Analytics API of the Claude platform. The data describes artifact creation and covers one day. It is served by the GET operation named Get Artifact Activity, at this path:

```
GET /v1/organizations/analytics/artifacts
```